100,000 input tokens and 3 tool uses are the two defaults that govern tool result clearing in Claude API context editing, a beta that needs the `context-management-2025-06-27` header. The first number marks the prompt size that must be exceeded before any clearing starts. The second states how many of the latest tool use/result pairs (a call from Claude plus its output) remain once the API has removed older interactions, earliest ones first. On a `clear_tool_uses_20250919` edit, the start point is changed through `trigger` and the retained count through `keep`.